Three people at a medical equipment distributor share one hospital account: a sales rep, a product specialist and their manager. Each looks up the account separately, and they arrive at meetings with three different versions of its state.

Asking Claude Tag in the account's channel addresses this. Claude Tag is Claude added to a channel as @Claude. With the team's customer relationship management (CRM) system connected to that channel, one of them posts a question such as "@Claude what are the open items on this account?" Claude Tag answers questions about deal or account state in the thread, so everyone working on the account reads the same answer. The specialist and the manager open the thread and see exactly what the rep saw.